**How do I get a list of all the plugins my company has published? I'm using Python.**

Use the Plugins API, which is available to Claude Enterprise organizations only. Put an Enterprise Admin API key with the `read:plugins` scope in the `ANTHROPIC_API_KEY` environment variable, then filter the list by owner with the Python SDK:

```python
client = anthropic.Anthropic()

plugins = client.organization.plugins.list(owner_type="organization", limit=20)

# Automatically fetches more pages as needed.
for plugin in plugins:
    print(f"{plugin.id}: {plugin.name}")
```

Passing `owner_type="organization"` returns the plugins in your organization's own marketplaces (a marketplace is a container of plugins), ordered newest first. You don't write a paging loop, because iterating with `for` requests further pages when they are needed. For that reason `limit=20` sets the page size and does not cap the total.